# Checklist: working with threads in a Cowork project

For organizations that deploy Claude Desktop with their own model provider and have turned on the project coordinator. A thread is a line of work within the project, separate from the project's own chat. Run through these checks before concluding that something went wrong.

**When you want another model in a thread**
- Ask Claude in the thread, or pick the model there yourself.
- Expect Claude to pass over a model that Claude Desktop knows can't run Auto mode. Claude Haiku 4.5 is an example.
- Expect it also to pass over a model that Claude Desktop can't recognize, for as long as the thread is in Auto mode.
- The same two limits apply when you ask in the project's chat for a new starting model. Your own choice, in the thread or in the project's settings, can be any model.

**When a thread produced a document you can't find locally**
- A document that lives elsewhere, such as a Google Doc, arrives as a card with a link whenever a thread makes or changes it.
- Check **Context** on the project's page, where the document is listed too.

**When you edit a message in the project's chat**
- An edit that changes nothing, like a corrected typo in a message Claude already answered, might bring no new reply.
- An edit to a message that started a thread waits if that thread is resolved and its work was stopped before it was done. It is delivered with the next message in that thread.